**Decision guide: where to tap Claude API traffic when thinking blocks are being invalidated**

Preserved thinking (on models including Claude Mythos 5.2 and Claude Fable 5.2) ties each `thinking` block's `signature` to the system prompt, tools and messages that came before it. The Claude API checks the conversation as it was sent, so a diagnostic capture is useful only if it shows the request in its sent form. Three situations decide where the capture belongs.

**Your code calls the API directly.** Capture at the HTTP layer if you can, using an SDK hook, a logging transport or a proxy. Dumping the application's own message objects is tempting but misleading. A lossy trip through those types is one of the edits that the check detects, and a dump of the objects conceals precisely that re-serialization.

**A gateway, proxy or model router sits in the path.** Take the capture on the outbound side of that layer. A router is able to change the system prompt, the tool list or the history after your code has finished assembling the request, and a capture taken earlier would miss those changes.

**Nothing captures bodies today.** Add the capture as the opening change of your preserved-thinking migration. Without it there is no channel through which to measure what follows.

At whichever point you tap, save two things only: the request body and the `anthropic-beta` header. Leave out `x-api-key` and `Authorization`. The replay probe, `drop_block_probe.py`, reads nothing beyond the body and that beta header, and it prints a warning if a capture contains a credential.